Loading additional files each time Claude Code launches can be arranged from within a project's `./CLAUDE.md`. The user adds a reference of the form `@path/to/file.md` to it, and the named file is loaded at launch. This feature, importing other files into CLAUDE.md, was the single item listed in the changelog for version 0.2.107.